`first_id` is a field in the response of List Workspace Members, a beta organization endpoint of the Claude API. It contains the first ID in the `data` list, the array of members on the current page, and its type is string or null. Sending that value as the `before_id` query parameter retrieves the previous page.

```
GET /v1/organizations/workspaces/{workspace_id}/members?before_id=<first_id value>
```